A developer at a payments startup has built a code-review bot and already created an agent and a session from PHP. The session sits there doing nothing, and she needs a way to tell it to look at the authentication code.

In Claude Managed Agents, a session receives instructions as events. The PHP SDK's beta namespace provides `$client->beta->sessions->events->send()`, which takes the session ID as its first argument and a named `events:` argument holding an array of event objects. An instruction from the user is an event of type `user.message`, whose `content` is an array of blocks:

```php
$client->beta->sessions->events->send(
    $session->id,
    events: [
        [
            'type' => 'user.message',
            'content' => [['type' => 'text', 'text' => 'Review the auth module']],
        ],
    ],
);
```

Here `$session` is the object returned by `$client->beta->sessions->create()`. Even a single message goes inside the `events:` array.